**I've been auditing `stack/openshell` in the openshell-policy quickstart, and it seems the supervisor containers share the gateway client certificate. Is that a known gap?**

Yes, and the architecture document in anthropics/claude-quickstarts says so. With `stack/openshell`, `make pki` makes one client certificate, and `gateway.toml` names it as the Docker driver's `guest_tls_cert`, so every sandbox's supervisor container holds it. That certificate can approve rules, create sandboxes and read sandbox logs. The supervisor is the container that ends TLS and parses the agent's traffic, so a bug there would put the certificate in the agent's hands. According to the document, a second certificate for supervisors, with a subject the gateway maps to no user, would close the gap. Which subject that is needs NVIDIA's word, and it remains an open point.